To let a localization agent push translated strings and open tickets through an MCP server, a volunteer for an open-source calendar app has drafted a startup script that copies two tokens into the container. Claude Managed Agents makes the script unnecessary, because credentials are attached by Anthropic-side proxies once a request has already left the session's sandbox.

The two kinds of traffic take separate paths. An MCP tool call passes through a proxy that fetches the credential from the vault, Anthropic's managed credential store, and adds it to the outbound request. For a GitHub repository attached to the session, `git pull`, `git push` and GitHub REST calls pass through a git proxy, which injects the `authorization_token` of the `github_repository` resource.

So the volunteer stores the MCP token in a vault referenced by `vault_ids` and sets the GitHub token on the attached repository resource.